**Q:** Is it safe to chain calls on whatever the Zoom Video SDK getters return, or do I need some kind of check first?

**A:** Check first. The Zoom plugin's Video SDK for Windows guide, in Anthropic's knowledge-work-plugins repository, lists "Check nullptr Before Use" among its critical timing rules. Its example stores the result of `user->GetVideoCanvas()` in an `IZoomVideoSDKCanvas*` and calls `subscribeWithView(hwnd, aspect, resolution)` only if that pointer is non-null:

```cpp
IZoomVideoSDKCanvas* canvas = user->GetVideoCanvas();
if (canvas) {
    canvas->subscribeWithView(hwnd, aspect, resolution);
}
```

The guide's screen share example applies the same habit, testing both the share action and the share canvas before calling methods on them.